**Q: Can I point at a specific Claude Code session by name instead of describing it as "the one in my other terminal"?**

Yes, in Claude Code v2.1.232 or later. Type `@` and the first letters of the session's name, then choose it from the typeahead, just as you would @-mention a subagent. Claude Code inserts a mention such as `@api-worker`:

```text
Let @api-worker know the schema migration finished
```

Along with inserting the mention, Claude Code tells Claude which session it refers to. Claude can then send the cross-session message, a piece of text delivered from one of your sessions to another, straight to that target without first listing your sessions to find it.